**Q: Splitting on headings obviously gives the nicest chunks, so I plan to use it for every file in my RAG project, PDFs included. Any reason not to?**

You're right about the quality but wrong about "every file". Structure-based chunking divides text along a document's natural structure, meaning its headers, paragraphs and sections. It gives the cleanest, most meaningful chunks for a RAG (Retrieval Augmented Generation) pipeline on the Claude API, because each chunk represents a complete section. The catch is that it only works when you have guarantees about document structure, as with well-formatted Markdown files. Many real-world documents are plain text or PDFs without clear structural markers. For those, size-based chunking, which cuts equal-length strings, works with any document type.